**Adding a memory to a memory store from Rust**

A new memory enters a memory store through a `POST` to `/v1/memory_stores/{memory_store_id}/memories`, and the result is a `BetaManagedAgentsMemory`. Rust programs that use anthropic-sdk-rust, the Anthropic Rust SDK, make that request with `create(MemoryCreateParams)` on the beta memories client, reached as `client.beta().memory_stores().memories()`. Four other methods sit beside `create` on that client: `retrieve`, `update`, `list` and `delete`.

```rust
// new_memory is a MemoryCreateParams
client
    .beta()
    .memory_stores()
    .memories()
    .create(new_memory)
    .await
```